**`enforceAvailableModels` and `fallbackModel`**

`enforceAvailableModels` is a Claude Code setting that keeps the Default choice in `/model` inside your `availableModels` allowlist. `fallbackModel` names backup models for when the primary model is overloaded. Both are model and response settings with the scope `Any file`, so they can go in user, project, local, or managed settings.